**Q: I've shipped LLM features before and won't merge agent changes without a check in CI. Does the Claude for commerce blueprint help me set up testing, or do I write the harness myself?**

The blueprint's Claude Code plugin includes a command for this:

```text
/author-commerce-evals
```

It builds an eval suite made of three pieces: a runner, an initial set of cases written against your own catalog, and a replay gate for CI. The replay gate is the part that addresses your CI requirement.

`/author-commerce-evals` is one of four commands in the Claude for commerce plugin. A related one, `/add-commerce-flow`, writes the first eval cases for each flow it adds to an existing shopping or merchant agent.